Does the coordinator need to be the most capable model available? A developer building a dependency scanner for open-source maintainers has Claude Sonnet 5.5 subagents reading code through Claude Managed Agents multiagent orchestration, and considers paying more for the agent that directs them, called the orchestrator.

Anthropic's defect-search benchmark found little gain. With Claude Sonnet 5.5 subagents and the orchestrator at `high` effort, mean F1 (the accuracy score) barely moved: 0.831 under Claude Opus 5.5 at $139 USD per run, 0.825 under Claude Fable 5.1 at $172 USD, and 0.833 under Claude Fable 5.2 at $165 USD.

Claude Fable 5.2 cost 19% more than Claude Opus 5.5 for a 0.2-point edge, and the 95% interval (1.3 lower to 1.7 higher) includes zero. On these numbers, Claude Opus 5.5 is the economical orchestrator for the scanner.